**404 Not Found in Zoom user and meeting provisioning**

404 Not Found, according to the Zoom plugin's "User and Meeting Creation Chain" guide (anthropics/knowledge-work-plugins repository), means the Zoom user is not active or not found. The listed fix is to wait for activation or verify the user ID. The guide's `createMeetingForUser` function, which schedules a meeting for a given user, turns this status into a readable error:

```javascript
if (error.response?.status === 404) {
  throw new Error(`User ${userId} not found or not active`);
}
```